**Calling `query()` from inside a `UserPromptSubmit` hook and reusing my main options object. Infinite recursion. Fix?**

Omit the hook from the options you pass to that inner `query()` call. In the Claude Agent SDK, when a `UserPromptSubmit` hook calls `query()` with options that register the same hook, the hook runs again, and that can loop forever. Give the inner call options without that hook, and this path to the loop is closed.

A separate cause can produce a similar loop: a background subagent reporting back also reruns the hook. For that case, cap the number of spawns with a shared variable and reset it when your app sends the user's next prompt.